**Surely the look of my instructions doesn't matter?**

*I've written prompts for years and always figured only the meaning counts. Mine are full of headings, asterisks and nested bullets because that's easier for me to maintain. Could that be related to how Markdown-heavy Claude's replies are?*

It could be. The formatting of a prompt might influence the formatting of Claude's output, so matching the prompt's style to the result you want is one of the effective ways to steer responses. In your case, taking the Markdown out of the prompt can reduce the Markdown that comes back. Try rewriting those headings and bullets as plain paragraphs and compare the replies. Treat it as an influence and not a guarantee, and pair it with a direct description of the format you're after.